**Q: I'd like our dashboard to group Claude Desktop policy failures by cause. Does the event say what kind of limit was missing?**

The `why` attribute of the `desktop_local_policy_check_failed` event does, in Claude Desktop 19.28495.1 or later. Claude Desktop sends the event when Claude Code's managed settings on a device lack a limit from your policy. `why` holds one word for the first kind of limit that is missing, such as `sent_sandbox` for the sandbox settings or `sent_rules` for permission rules. The value `settings_unanswered` means that Claude Code didn't say which settings it applies. Because `why` covers only the first kind, check the warning in the device's `main.log` or diagnostic report, which names the missing limits.